"Any value" is the Allowed values option that lets Claude Enterprise users enter their own code for a spend tag. When a tag allows any value, a user tagging a chat can type one on web and desktop. Admins in the organization can see what was typed. The value stays even if the user removes the tag or the chat is deleted, so it shouldn't include sensitive information.